**Go-live checklist for a self-hosted Claude Managed Agents server**

Work through these items before people rely on a deployment where you host both the Managed Agents service and the sandboxes in which agent tools run.

- [ ] **A database is attached.** Use PostgreSQL 16 or later. Without one, the server's data lives in memory, and the next restart wipes it.
- [ ] **Every worker has isolation around it.** Workers are the programs that run an agent's shell and file tools. The `bash` tool is a real shell that has the worker process's permissions and network access, and the worker adds no isolation. The Docker Compose stack and the `cma-sandboxes` Helm chart start each session's worker in a separate container or pod. For a worker you start yourself, confirm that it sits in a disposable container or VM holding nothing you need to protect.
- [ ] **Dynamic workflows were reviewed.** They are enabled by default. With them, agents write scripts that execute in the server's own process, where no sandbox applies. Study how workflows run on your server.
- [ ] **Trust levels are split by deployment.** The security model for self-hosted sandboxes suggests one workspace and environment per trust boundary. When you host the service too, each trust level needs a deployment of its own.
- [ ] **Inherited duties have owners.** The rest of that security model still applies, but the duties it gives Anthropic are now yours. They include securing the server, hosting memory stores, and detecting unusual usage.
- [ ] **Someone owns operations and upgrades.** You run and secure the server, its database, and the sandboxes, and each new release is installed by you.